**Q: I pushed a profile with `deploymentMode` set to `3p` and nothing else. I assumed that blocks claude.ai outright, but my test Mac opened regular Claude Desktop. What went wrong?**

The profile has nothing to connect to. With `deploymentMode` set to `3p` (third-party inference), Claude Desktop uses the connection that the managed source sets, such as an inference provider or bootstrap keys, and the sign-in screen drops the **Or sign in with Claude.ai** option. When that same managed source sets no connection, the app opens standard Claude Desktop, where users sign in to claude.ai. Add the inference provider or bootstrap keys to the same profile that carries `deploymentMode`. Check the app version too, because the key requires Claude Desktop 4.16336.0 or later.